**Two plugin server messages: access and Code sessions**

"Claude can't access `<server-name>`." is a Claude Desktop on 3P (third-party) message about a remote MCP server that a plugin provides. When it appears, check that the user has signed in to that server.

"Open a Code session that loads this connector, then try again" is another message about plugin servers, which the app shows as connectors. Starting a local Code session that loads the plugin resolves it.